On a furniture-restoration quoting site, the agent names its own estimate documents. The developer's draft joins an output folder with whatever name each file reports and writes there, with every job sharing that folder.

The name is the part to change. When downloading files from a Managed Agents session on Claude Platform, never write to a path taken from `f.filename`, because that value is untrusted. Save each file under its `f.id`, inside a folder per session such as `session_files/${session.id}`. In TypeScript, with `files` returned by the beta call `client.beta.files.list`:

```typescript
import fs from "fs";

const outDir = `session_files/${session.id}`;
fs.mkdirSync(outDir, { recursive: true });

for (const f of files.data) {
  if (!f.downloadable) continue;
  const resp = await client.beta.files.download(f.id);
  const outPath = `${outDir}/${f.id}`;
  fs.writeFileSync(outPath, Buffer.from(await resp.arrayBuffer()));
  console.log(`Saved ${f.filename} to ${outPath}`);
}
```

Here the reported name appears only in the log line, and the location on disk comes from the two IDs.